**Q: Cron times in Claude Code sessions are UTC, right? I was about to convert my 9am job.**

UTC isn't the rule. Session-scoped scheduled tasks run in the time zone of the machine or container that runs Claude Code. The cron expression `0 9 * * *` therefore means 9am in that zone, whatever it is. If Claude Code runs on a laptop set to your own zone, no conversion is needed. Inside a container, the container's zone applies, so check it before writing the schedule. Note also that the start may not land on the exact minute: Claude Code starts daily recurring tasks 0 to 30 minutes late to keep many sessions from calling the API at the same moment.